The `beta:` prefix in `ant beta:agents list` never reaches the URL. When `ant`, the command-line interface for the Claude API, runs that command, it sends a `GET` request to `/v1/agents` on `api.anthropic.com`. The beta status of agents is expressed in a header that the CLI adds automatically, as the start of the example `--debug` trace shows:

```text
GET /v1/agents HTTP/1.1
Host: api.anthropic.com
Anthropic-Beta: managed-agents-2026-04-01
```

The path contains only the `v1` segment and the resource name.